**Q: My custom tool is called `convert_units` and it lives on a server registered as `converter`. To pre-approve it, I list `"convert_units"` in the allowed tools, correct?**

Use the longer name that includes the server. In the Claude Agent SDK, the `convert_units` tool on the server registered as `converter` is pre-approved by listing `mcp__converter__convert_units`, with double underscores between the three parts. The option is `allowed_tools` in Python and `allowedTools` in TypeScript. Below, `converter_server` and `converterServer` are the in-process MCP servers that hold the tool.

```python
options = ClaudeAgentOptions(
    mcp_servers={"converter": converter_server},
    allowed_tools=["mcp__converter__convert_units"],
)
```

```typescript
options: {
  mcpServers: { converter: converterServer },
  allowedTools: ["mcp__converter__convert_units"]
}
```

The string is identical in both languages, and the options go to `query`.